**Q:** Odd thing happened: Claude closed out a few comment threads on my wireframe and answered one, and I never got an approval prompt. This is Design in Claude Desktop on third-party (3P). Should it have asked me?

**A:** Not for resolving. Claude can mark any comment thread that it sees on a design or deck as resolved without asking you.

Replies depend on where Claude is working. In a chat, a task, or a scheduled run in the Claude tab, Claude can reply to those threads without asking. In a Code session, Claude asks before it replies. If you were in a chat or task, both actions were expected.